**Exercises: choose the next move for a stalled eval loop**

In eval hill-climbing (`/claude-api hillclimb`), a Claude-powered app is changed round by round against a fixed eval, and a per-round analyzer reads failures to suggest the next change to the tuned artifact. In each scenario below the test score has stalled and the remaining failures have been categorized.

**Scenario A.** A coding helper fails on a dozen separate topics. Each accounts for one or two failures, and the artifact says nothing about any of them.

*Answer:* Run a one-shot breadth pass, adding minimal coverage for all the uncovered topics in one round. This is the long tail. The analyzer targets the single behavior that most often costs the grade, so it goes worst bucket first and never arrives at buckets this small. With a dozen dimensions, at most 2 failures each and no artifact coverage, the pass gets further in one round than the serial loop does in ten.

**Scenario B.** One feature has received accurate-looking content in three successive rounds and has not moved. No score has leapt suspiciously.

*Answer:* Re-read that bucket's rubric before drafting a fourth round. Mid-run grader drift shows up as a feature that no added content can move. It does not announce itself with an implausible jump, so the calm scores prove nothing.

**Scenario C.** The rubric from Scenario B turned out to be wrong and has been edited. A teammate wants to apply it from the next round onward.

*Answer:* That is not enough. A mid-run rubric change brings three obligations: re-grade everything, quantify how far the grades shifted, and decide with the user whether the existing rounds still stand.